To get a risk across to stakeholders, begin with a clear statement of what might happen and its cause. Next put a size on the impact, then rate the likelihood as likely, possible or unlikely and give the evidence. After that, describe the actions being taken to manage it, and finish by asking for the specific help that would reduce the risk further. This five-step sequence is the one recommended by the stakeholder-update skill in Anthropic's product-management plugin.